**Reference card: one validation call, seven SDK spellings**

Teams that run services in several languages against Claude Managed Agents (beta, header `managed-agents-2026-04-01`) meet the same diagnostic under different names. A vault is the collection of credentials registered for one end user, and an `mcp_oauth` credential in it holds OAuth tokens for an MCP server. When refreshing such a credential fails, the validate operation reports why. The cause matters because each error type calls for different handling.

The REST form takes both IDs in the path:

```
POST /v1/vaults/{vault_id}/credentials/{credential_id}/mcp_oauth_validate
```

| Language | Call |
| --- | --- |
| Python | `client.beta.vaults.credentials.mcp_oauth_validate(...)` |
| Rust | `client.beta().vaults().credentials().mcp_oauth_validate(...)` |
| TypeScript | `client.beta.vaults.credentials.mcpOAuthValidate(...)` |
| Java | `client.beta().vaults().credentials().mcpOAuthValidate(...)` |
| PHP | `$client->beta->vaults->credentials->mcpOAuthValidate(...)` |
| C# | `client.Beta.Vaults.Credentials.McpOAuthValidate(...)` |
| Go | `client.Beta.Vaults.Credentials.MCPOAuthValidate(...)` |

C# and Go are the easiest pair to confuse. They differ only in capitalization: `Mcp` in C#, `MCP` in Go.

Whatever the language, the top-level `status` field (`Status` in C# and Go) selects the next step:

| Value | Meaning | Action |
| --- | --- | --- |
| `valid` | The token works. | Do nothing. |
| `invalid` | The grant no longer exists, or the OAuth server turned down the refresh with a 4xx. | Ask the end user to authorize again. |
| `unknown` | A transient problem occurred: a 5xx, a 429 or a network failure. | Wait, then retry. |

A 429 is numerically a 4xx code, yet it belongs under `unknown`. Branching on `status` keeps a rate-limited refresh from sending the user through a needless re-authorization.